# How to report a policy-blocked Claude Code plugin to your administrator

When your organization's managed settings stop a Claude Code plugin from installing, enabling or loading, the exact wording narrows down what to ask for.

1. **Copy the refusal.** An install may say `Plugin "<name>" is blocked by your organization's policy and cannot be installed`. For an enable, the same line ends `cannot be enabled`. The block can be on the plugin, on its marketplace (the catalog it comes from), or on a dependency.

2. **Check whether a reason is named.** An install or update can read `Plugin "<name>" is from marketplace "<marketplace>", which is blocked by your organization's policy` or `Plugin "<name>" depends on "<dep>", which is blocked by your organization's policy`.

3. **Recognize the `/plugin` wordings.** Installing from the `/plugin` panel can produce `Plugin "<name>" is blocked by your organization's policy and can't be installed` or `Can't install "<name>": dependency "<dep>" is blocked by your organization's policy`. Take these to your administrator as well.

4. **For a plugin that didn't load, open the Errors tab in `/plugin`.** `Marketplace "<name>" is not in the allowed marketplace list` or `Marketplace "<name>" is blocked by enterprise policy` means `strictKnownMarketplaces` omits, or `blockedMarketplaces` names, a marketplace you already registered, so one or more of its plugins weren't loaded.

5. **Read the guidance line.** A list of allowed sources, or `Contact your administrator to configure allowed marketplace sources`, signals the allowlist. `This marketplace source is explicitly blocked by your administrator` signals the blocklist.

6. **Send the lines and ask which entry applies.**